`TryPickCitationsSearchResultLocation` and `TryPickCitationsWebSearchResultLocation` are the two search-related accessors on `TextCitation`, the union type for a citation in a Claude response in the Anthropic C# SDK. Both names have `Citations` in the plural. The other three accessors differ in using the singular `Citation`: `TryPickCitationCharLocation`, `TryPickCitationPageLocation` and `TryPickCitationContentBlockLocation`, which cover character, page and content block locations.